# Non-essential telemetry in Claude Desktop on 3P

Non-essential telemetry is the product-usage analytics of Claude Desktop on third-party (3P): feature adoption, session counts, and UI interactions. It serves to understand in aggregate how the app is used, and it holds no prompt or response content. In Claude Desktop 20.3155.0 or later, it can include a new user's answer to the question about what kind of work they do. On Claude Platform on AWS and Claude Models on Google Cloud (Anthropic managed), Anthropic can link usage metrics to your organization's workspace. With `disableNonessentialTelemetry` set to `true`, no product analytics leave the device.